# Signing key rotation in the Access Transparency transparency log

Each organization with Access Transparency enabled has a transparency log (beta) of its Access Transparency events. Anthropic signs the log's checkpoints, the short statements that commit to all entries through a Merkle tree hash. This passage explains what survives when the signing key changes.

**Notice.** A planned rotation and its switch date are announced at least 30 days in advance, under "Published key fingerprints" in Anthropic's documentation. How a verifier prepares depends on how it obtains keys. One that pins published fingerprints must have the new fingerprint and the switch date before that date arrives. One that holds the key set locally refetches the set upon meeting a signature with a key hash it lacks. `axt-verify`, Anthropic's open-source verifier, has keys built into each release, so its users upgrade on the switch date.

**Why history carries over.** A consistency proof demonstrates that a newer checkpoint extends an older one with nothing removed or rewritten. That append-only proof is independent of the key that signed the older checkpoint, so a checkpoint saved before rotation is still a valid starting point. Two checks then suffice: verify one checkpoint signed by the new key, and verify the consistency proof leading to it from the saved one. Because any checkpoint commits to the entire history, the pair covers every earlier entry too.

**Archives.** Checkpoints stored long ago continue to verify against the verifier key set, which retains earlier keys after a planned rotation. With `axt-verify`, the flag matters. `--from` requires a signature that verifies under the ECDSA key built into the release, so an archive signed by a retired key has to be passed with `--from-trusted`.